Testing a Linked billing app (Claude Platform OAuth, beta) uses real money. A test user is a person you name who may link an organization before the app is live, and Anthropic charges that person's organization for the requests you bill to it. The charges work the same way as they do for any customer.